Keeping customer contacts up to date is one of the store tasks a Squarespace seller can do from Claude, and four tools cover it. Creating a contact maps to `squarespace_create_contact` and updating one maps to `squarespace_update_contact`, while getting and querying map to `squarespace_get_contact` and `squarespace_query_contacts`. All four come with the Squarespace plugin from the Claude marketplace.